**The MCP progress flow**

The progress flow of the Model Context Protocol (MCP), version 2026-07-28, has three stages. First, the client sends a method request that includes a `progressToken`, the value that asks for updates. Next, while the operation runs, the server may send progress notifications, for example 0.2, 0.6 and 1.0 out of 1.0. Last, the server sends the method response when the operation is complete. Progress notifications MUST stop after completion.